Brandon Fuller, CTO of ABC Legal, drew two repository-centered principles from deploying Claude Managed Agents. The first is to think of everything as code: "Code is just structured text. LLMs are text engines." He applies it to traditional software and equally to prompts, schemas, dispatch rules, notification templates and business configurations. The second is to use the pull request as the control surface, because line-by-line comments, approval workflows and immutable audit trails come free with version control and suit both AI and human review.